Fatima, a QA engineer, told Claude Code to use PowerShell for the commands she types with the `!` prefix in the input box, yet they still run in Bash. Her settings file contains:

```json
{
  "defaultShell": "powershell"
}
```

The setting is valid, but `"powershell"` only works while Claude Code's PowerShell tool is on. Fatima enables that tool by setting the environment variable `CLAUDE_CODE_USE_POWERSHELL_TOOL=1`.

What she saw was the fallback rule: when the shell named in `defaultShell` isn't available, Claude Code uses the other one. A value of `"powershell"` falls back to Bash when the PowerShell tool is off. The reverse also holds, so a value of `"bash"` falls back to PowerShell on a machine where Bash isn't installed.